**Q: I'm new to this. If I switch CRMs in Claude's Small Business plugin, say from Zoho to HubSpot, does that change what I need for skills that look at my email or find meeting times?**

The requirement stays the same. Anthropic's Small Business plugin reads one "CRM of record", the single connected system among HubSpot, Monday.com, Salesforce and Zoho CRM that it uses for leads and pipeline totals. Its shared CRM-of-record reference says that a skill needing email context or open time slots still needs Gmail and Calendar, whichever CRM is behind it. For example, a skill that wants to check recent correspondence with a lead relies on Gmail for it, and one that proposes a free slot for a call relies on Calendar.